To answer a Claude approval prompt on Anthropic's desk pet, press the front button (A) to approve or the right button (B) to deny. Outside an approval, the front button advances to the next screen, while the right button scrolls the transcript on the normal screen and turns the page on the Pet and Info screens. The menu opens when A is held. These are the controls of the claude-desktop-buddy device.